A new hire at an agency on the Team plan opens claude.ai/code and finds no sign-in button, only the message "GitHub access is required for Claude Code cloud sessions".

Connecting GitHub for Claude Code cloud sessions is a one-time step. In the browser, you sign in at claude.ai/code with your claude.ai account, continue to GitHub when asked, and approve the authorization request. People who already use the GitHub CLI can connect from the terminal instead, with `/web-setup` in the Claude Code CLI; on Team and Enterprise plans, that needs an Owner to turn on Quick setup.

On those two plans, connecting github.com in the browser works only after an Owner of the Claude organization turns on the GitHub connector at **Organization settings > Connectors**. The new hire should ask an Owner to enable it, then reload claude.ai/code.